On a Monday morning, an integrations engineer named Aiko finds that one of her connected tool servers failed to come up in her editor. She also works with the editor set to another language and wants to know what decides how her usage reset time is written.

Claude Code 2.1.334 changed both things in its VS Code extension. In the MCP servers dialog, which lists those connected servers, a server that failed to connect now offers Reconnect before Authenticate. Aiko therefore sees Reconnect as the first of the two options.

Usage reset times were changed to follow VS Code's display language. That holds when the time format setting is left at its default, so if Aiko has not altered that setting, the reset time matches the language her editor displays.